Regulatory Legal is a plugin listed in the Claude marketplace on claude.com. According to its listing, it does four jobs. It watches regulatory feeds, and it diffs new rules against a team's policy library, meaning it compares the two. It also tracks comment deadlines and open gaps, and it writes the digest that the team reads on Monday morning. The marketplace page offers an "Add to Claude" link for the plugin.